A latency report for a threaded Claude API application is incomplete without one extra number: how many large requests went out after each conversation's first call, judged by request bytes. That count exposes cases where a message thread, meant to let later calls send only new messages, fell back to sending the full conversation or was dropped, neither of which necessarily surfaces as an error. Keep it next to each timing figure.